During live quiz nights, a trivia host app asks Claude for a witty comment after each round while the whole pub waits. The developer wants quicker replies and assumes that any speed option means rewriting the C# code against the beta client and its types.

Fast mode is the Claude API feature for this, and no such rewrite is needed. In the C# SDK it is requested by setting `Speed = Speed.Fast` on `MessageCreateParams` in an ordinary, non-beta `client.Messages.Create` call:

```csharp
var response = await client.Messages.Create(new MessageCreateParams {
    Model = "claude-opus-5-5", MaxTokens = 4096,
    Speed = Speed.Fast,
    Messages = [...],
});
```

The example uses `claude-opus-5-5`; check fast mode support before choosing another model. Both `Anthropic.Models.Messages` and `Anthropic.Models.Beta.Messages` define `Speed` and `MessageCreateParams`, and this call uses the versions in `Anthropic.Models.Messages`.